**Quick check: EULER's Claude plugin has tools for partner contacts and portal invites, plus something for quizzes, correct?**

Correct on all three. EULER, the Claude marketplace plugin for managing a partner program and accessing a Partner Data Lake, includes two tools for partner contacts, `list_partner_contacts` and `create_partner_contact`, and one for portal invitations, `invite_partners_to_portal`. Quizzes are covered by a pair of tools named `quizzes` and `quizzes_manage`. A second pair follows the same naming pattern for flows: `flows` and `flows_manage`. These seven tools are among the 24 that appear on EULER's marketplace listing.